How to scan a repository with Claude Security on Claude Mythos 5

Claude Security is an Anthropic product that scans codebases for vulnerabilities and suggests patches for human review. Its scans began running on Claude Mythos 5 on August 21, 2026, when the product was in public beta for Claude Enterprise customers. A Mythos 5 scan needs no separate add-on and is billed as standard token usage under the organization's existing plan.

Step 1. An Enterprise admin enables Claude Security in the admin console.

Step 2. A user goes to claude.ai/security and selects the repository to scan with Claude Mythos 5. Claude Security is for code that the customer owns.

Step 3. Read the findings. Each one carries a CWE (Common Weakness Enumeration) category, a confidence rating, a severity rating and a suggested fix.

Step 4. Open Claude Code on the web to implement a fix. Interactive patching runs on whichever models the organization already has access to in Claude Code. Running a Mythos scan does not extend Mythos access to other surfaces.

Step 5. Have a person review the patch. A human must review and approve every patch before it can be implemented.

The scan delivers detailed findings rather than raw model outputs, and it does not expose Claude Mythos 5 itself. Anthropic says this design lets defenders draw on the capabilities of Mythos 5 without the model becoming accessible to people who might misuse it.